**Q: I'm new to the LSEG plugin in anthropics/financial-services. I assume I have to give `/analyze-bond-rv` a benchmark bond and a date every time, right?**

No, both are optional. The one required input for `/analyze-bond-rv` in the LSEG Financial Analytics Plugin is the bond identifier, or several identifiers, supplied as an ISIN, RIC or CUSIP. The command's argument hint reflects this:

```
<ISIN, RIC, or CUSIP> [vs benchmark]
```

In the first step of the workflow, the command tells Claude to ask the user for three things: the bond identifier(s), an optional benchmark bond for comparison, and an optional valuation date. If you leave the valuation date out, it defaults to today.